`support_handoff` is one of the bridge events that a mobile wrapper around Zoom Virtual Agent forwards; exit and URL commands are the others listed with it. The virtual-agent skill of the Zoom plugin for Claude makes this forwarding the sixth step of its seven-step lifecycle and limits it to mobile wrappers. In the skill's architecture, the native bridge for Android/iOS is an optional layer.